Marisol builds a booking app for a small yoga studio and already writes most of her code with Claude Code. Her database chores happen somewhere else, and she would rather describe what she needs in plain sentences in the same place where she codes.

The Prisma plugin in the Claude plugin marketplace addresses this. Its listing describes it as a Prisma MCP (Model Context Protocol) integration that brings natural language database management to Claude Code. It covers four areas: Postgres database management, schema migrations, SQL queries and connection string management. A schema migration is a change to the structure of a database, such as adding a table. After installing the plugin, Marisol can provision Prisma Postgres databases, run migrations and interact with her data directly by typing what she wants as an ordinary prompt.